Securing a multi-year investment is what earns the top score range, 5-6, for the funding side of AI readiness. An organization that has established an annual AI budget receives 3-4, and one that funds AI project by project receives 1-2. In Anthropic's Enterprise AI Transformation Guide, these three stages make up the budget and resources dimension, one of eight in its readiness matrix.